# Worked example: sandbox settings for a web project in Claude Code

A team on macOS builds a web app and tests it with Playwright. They run Claude Code with its Bash sandbox on and want one shared configuration in `.claude/settings.json`. Every key they pick can go in any settings file, so the project file is a valid home.

**Paths.** The build writes to a cache directory, so they add it to `sandbox.filesystem.allowWrite`. A folder of reference fixtures should stay unchanged and goes into `sandbox.filesystem.denyWrite`. An archive that the commands have no reason to open is listed in `sandbox.filesystem.denyRead`. The release directory goes under `sandbox.filesystem.ask`, so it is approved before a sandboxed command uses it. All four sit under `sandbox.filesystem`.

**Domains.** Under `sandbox.network`, they put their package registry and a wildcard for company hosts into `sandbox.network.allowedDomains`, which stops the prompts for those domains. One company host should stay off limits, and `sandbox.network.deniedDomains` blocks it despite the wildcard.

**Local services.** The dev server must listen on a port and the tests must connect to localhost, which `sandbox.network.allowLocalBinding` permits on macOS. Playwright needs its XPC services, so they add `sandbox.network.allowMachLookup`, the same macOS key that serves the iOS Simulator.

**Sockets.** The tests use one Unix socket. The team lists its path in `sandbox.network.allowUnixSockets`, which works on macOS, and passes over `sandbox.network.allowAllUnixSockets` because it would open every Unix socket.

**Noise.** The build tool predictably probes a path it doesn't need, and `sandbox.ignoreViolations` silences the resulting violation reports.